**Porting guide: handling read-only credentials across SDK languages**

When code that reads Claude Tag Bundle credentials moves from one SDK to another, two response fields need attention. Both belong to the Claude Tag API, a beta open only to Claude Enterprise organizations. A read-only credential is one that this API can read but can't update or delete.

The flag itself changes spelling:

| Name | Where |
| --- | --- |
| `read_only` | The API's field name |
| `readOnly` | Java, PHP |
| `ReadOnly` | C#, Go |

The path list is renamed the same way: `path_prefixes` becomes `pathPrefixes` in Java and PHP and `PathPrefixes` in C# and Go. For a read-only credential, that field never holds data, because the API doesn't expose the paths that the credential matches. The absent value is `null` in JSON, `None` in Python and Rust, `nil` in Ruby and Go, and `Optional.empty()` in Java. Ported code should handle that value and direct the reader to claude.ai for the paths.

Test the port against credentials that are read-only for different reasons:

1. **An unsupported type.** The API adds only `bearer`, `basic`, `gcp_service_account_key` and `oauth2_jwt_bearer`. A credential with another `auth.type`, for example `oauth2_authorization_code` or `aws_sigv4`, is read-only, so a switch on type needs a default branch.
2. **A credential that Claude can't use.** One that is awaiting approval, or that isn't enabled in claude.ai, is read-only too.

The second case shows why the type alone can't stand in for the flag. Branch on the flag.